"Which class do I use, and why are there two?" asks a developer adding Claude to a bike-repair shop's Ruby booking system through Amazon Bedrock. Autocomplete offers two similar names, and picking one at random left a gem missing.

The Anthropic Ruby SDK has one Bedrock client per endpoint, and each has its own dependency:

- `Anthropic::BedrockMantleClient` goes with the `bedrock-mantle` endpoint and requires the `aws-sdk-core` gem.
- `Anthropic::BedrockClient` goes with the `InvokeModel` API on the `bedrock-runtime` endpoint and requires the `aws-sdk-bedrockruntime` gem.

The endpoint settles the choice. If the shop's setup uses `bedrock-mantle`, the developer installs:

```bash
bundle add anthropic
bundle add aws-sdk-core
```

For `InvokeModel` on `bedrock-runtime`, the second line becomes `bundle add aws-sdk-bedrockruntime`, and the code uses `Anthropic::BedrockClient`. Neither class is the one for Claude Platform on AWS, which has its own beta client, `Anthropic::AWSClient`.